A usage browser at a wind farm operator has a tab for the moments when staff gave or withdrew consent. Its developer expects extra consent entries with no organization attached, finds none, and schedules a job that searches ever older date ranges for them.

That job can be removed. The Activity Feed of Claude's Compliance API, the organization's event log at `GET /v1/compliance/activities`, has two consent activity types: `user_consent_recorded` and `user_consent_revoked`. It returns them only when `organization_id` has a value. The age of the activity makes no difference, so an earlier `created_at` window will not reveal consent activities whose `organization_id` is missing. The tab can group every consent entry it receives by `organization_id`, since each returned entry has one.